Rafael has written a working Python function that adds a number of days to a date, for a library's loan-renewal assistant built on Claude through Amazon Bedrock. The function sits on his server, and Claude has been told nothing about it.

What he lacks is a JSON Schema. In tool use, every tool function, meaning code executed when Claude needs additional information, must be described to Claude by such a schema. It tells Claude what arguments the function requires, and it helps Claude understand when and how to use the tool.

Rafael writes a schema whose description explains what the tool does, when to use it and what it returns, and he adds detailed descriptions for each parameter. He then calls Claude with that schema, runs the function when Claude requests it, and provides the results back to Claude.